**Does the Regulatory Counsel plugin's setup ask law-firm lawyers and in-house lawyers different escalation questions? I'd guess it does.**

Yes, it does. The `/regulatory-legal:cold-start-interview` skill in Anthropic's claude-for-legal repository branches on the practice setting you choose. If you pick midsize or large firm, it asks about your approval chain, your billing thresholds, and who signs off above you. If you pick in-house, it asks about your escalation matrix, who the GC or CLO (general counsel or chief legal officer) is, and when something goes to the business. Both sets of answers go toward shaping the gap-response process and the escalation entries in the practice profile that the interview writes for the plugin.